**My Claude Code status line shows rate-limit and prompt cache info. Do I have to poll on a timer to catch the moment a limit resets or the cache expires?**

Not for those two moments, because Claude Code treats them as update triggers for the status line, the scripted bar at the bottom of the interface. It re-runs your script when a rate-limit window reaches its `resets_at` time, and also when a warm prompt cache reaches its `expires_at` time.

Both triggers are tied to the JSON data your script last received: the rate-limit window or the warm cache has to be in that data. To update the display between events, as a clock would need, add the optional `refreshInterval` setting, which re-runs the command every N seconds.